Conversational expense submission is a Claude-powered capability in Brex's spend management platform. According to Anthropic's Brex case study, the system analyzes contextual information such as calendar events, location data and spending patterns. It uses that information to categorize expenses and apply compliance rules automatically, without requiring manual input from the employee who made the purchase.